`str_replace` exchanges old text for new text in a file, and `insert` places text at a specific line number. Both are editing commands of the Claude API text editor tool. A supported model such as claude-opus-5-6 might request one of them after it has examined a file or directory with `view`. A change is possible at that point but not certain. Here is a `str_replace` input that adds a missing colon:

```json
{
  "command": "str_replace",
  "path": "primes.py",
  "old_str": "for num in range(2, limit + 1)",
  "new_str": "for num in range(2, limit + 1):"
}
```